Hana joined a design systems team last week. A colleague's Claude Code has colors that she can't find on her own machine, and she wants to know where those choices come from and why the two lists differ.

The `/theme` command in Claude Code draws on three sources. It lists the built-in presets, such as `dark` and `light`. It adds any custom themes that the user has defined, which are JSON files kept in `~/.claude/themes/`. It also includes any themes contributed by installed plugins.

Her colleague's extra entries are therefore either custom themes or themes from a plugin that Hana hasn't installed. To get them in her own list, she can install a plugin that contributes the theme, or define a custom theme. The **New custom theme…** entry at the end of the `/theme` list creates one interactively.